**Finding out whether a gateway lets auto mode's checks through**

To learn whether an LLM gateway carries Claude Code auto mode's server-side checks, an operator compares a before value with an after value in one test session. The session should run in the shell that an affected developer normally uses, on Claude Code v2.1.345 or newer; older releases may not notice a gateway altering tool-use IDs. Launch it through the gateway with `claude --permission-mode auto`. The before value is taken ahead of any prompt, and the after value once Claude has replied to a request to run a shell command. Both come from the `/status` row labeled **Auto mode server**.